Three worries sit on a whiteboard at a warehouse-automation firm: one long agent job costing too much, one reply running too long, and total spending getting away from everyone. The developer had hoped that a single number would cover them all.

Claude Platform separates these jobs. For the cost of an entire Claude Managed Agents session, the control is a session budget, a dollar cap on the session's list cost, entered in cents ("500" is $5). For the length of an individual response, the control is `max_tokens`, which says nothing about what a whole session spends. Behind both stands a workspace spend limit, the final backstop.

The firm therefore puts a session budget on its Managed Agents jobs, sets `max_tokens` on its individual requests, and adds a workspace spend limit as the last line.